Minutes can still be drafted when there are no slides, pre-reads or written agenda, provided the discussion is not made up. The approach is to collect the agenda items by asking the user, put `[PLACEHOLDER — summarize discussion here]` wherever a discussion summary belongs, and flag those gaps clearly. Inventing what the board discussed is forbidden. These are the instructions Claude receives from board-minutes, the minutes-drafting skill in the corporate-legal plugin of Anthropic's claude-for-legal GitHub repository.